**Besides `"limit"`, what other budget types can I choose from? And where does the object go in Python?**

There are no others. For a session budget (a hard spend ceiling) in Claude Managed Agents (beta), `type` is always `"limit"`. The second field, `max_list_cost`, holds an `amount` in whole US cents as a string and a `currency`, an uppercase ISO-4217 code for which `USD` is the only supported value. In the Python SDK, the object is passed as `budget` to `client.beta.sessions.create`, alongside `agent` and `environment_id`:

```python
session = client.beta.sessions.create(
    agent=agent.id,
    environment_id=environment.id,
    budget={
        "type": "limit",
        "max_list_cost": {"amount": "125", "currency": "USD"},
    },
)
print(session.id, session.budget.max_list_cost.amount)  # sesn_01... 125
```

This call caps the session at $1.25.